Yuki reviews many short-lived client repositories and carries one personal helper for browser checks. Copying its file into each project means trusting each new folder before the helper's tool server will load in Claude Code, and she wants to skip that step for a file she wrote herself.

Claude Code checks folder trust for inline MCP servers in project and `--add-dir` agent files, but it loads two kinds of `mcpServers` entry without that check:

* a name that references a server already configured, such as `- github`
* an inline server in an agent file from `~/.claude/agents/`, in an agent passed with `--agents` or the SDK `agents` option, or in one supplied by managed settings

Yuki can keep her subagent's file in `~/.claude/agents/`, where its inline server loads without a folder trust check. MCP restrictions such as `deniedMcpServers` policies still apply to it.